**When exactly do I stop reading a Managed Agents event stream in Rust?**

*I exit on the first idle status, figuring idle means finished. Some runs with tool approvals get cut short, though.*

Idle alone isn't enough in Claude Managed Agents (beta). A `SessionStatusIdle` event has a `stop_reason`, and when `idle.stop_reason.kind()` returns `"requires_action"` your loop must keep going. Break on idle only for any other reason. `SessionStatusTerminated` ends the loop unconditionally.

```rust
use anthropic::types::beta::sessions::events::BetaManagedAgentsStreamSessionEvents as Event;

while let Some(event) = stream.try_next().await? {
    match event {
        Event::SessionStatusIdle(idle) => {
            if idle.stop_reason.kind() != "requires_action" {
                println!("Stopped: {}", idle.stop_reason.kind());
                break;
            }
        }
        Event::SessionStatusTerminated(_) => break,
        _ => {}
    }
}
```

The `stream` value is the result of `events.stream(&session.id).await?`, where `events` is `client.beta().sessions().events()`.